Sofia is building a parcel notifier for her lab and needs to turn varied subject lines and sender addresses into short, consistent words. Two helpers in the Package Tracking Watcher, a TypeScript listener (email-triggered script) in the Claude Agent SDK email agent demo, do this with string checks:

```typescript
function extractStatus(subject: string): string {
  const lower = subject.toLowerCase();
  if (lower.includes("delivered")) return "delivered";
  if (lower.includes("out for delivery")) return "out for delivery";
  if (lower.includes("shipped")) return "shipped";
  if (lower.includes("label created")) return "label created";
  return "updated";
}

function extractCarrier(from: string): string | null {
  if (from.includes("ups.com")) return "UPS";
  if (from.includes("fedex.com")) return "FedEx";
  if (from.includes("usps.com")) return "USPS";
  if (from.includes("amazon.com")) return "Amazon";
  return null;
}
```

Order decides the status: a subject containing both "shipped" and "delivered" counts as delivered, and one with none of the four phrases becomes "updated". The carrier is UPS, FedEx, USPS or Amazon depending on the sender domain, and `null` otherwise.